Registering an end customer as a user profile doesn't by itself tag any Claude API traffic; each request for that customer has to carry the profile's ID. SDK and CLI users pass it as the `user_profile_id` argument, spelled in their SDK's casing, while raw HTTP callers set the `anthropic-user-profile-id` header. This Python example creates a profile and uses it:

```python
profile = client.user_profiles.create(name="Example Corp")
message = client.messages.create(
    model="claude-opus-5-6",
    max_tokens=16000,
    messages=[{"role": "user", "content": "Summarize this ticket."}],
    user_profile_id=profile.id,
)
```